Halfway up a long conversation, a data analyst is reading SQL that Claude wrote and can't remember which of her questions produced it. Her habit has been to keep scrolling upward until the question comes into sight.

Claude Code's fullscreen rendering, the research-preview mode entered with `/tui fullscreen`, answers this at the top of the screen. While she is scrolled up, a dim header row sits at the top of the conversation and displays the most recent prompt that has scrolled above the view. A glance at that row tells her which of her prompts lies just above what she is reading.

The row also responds to the mouse. Clicking it jumps to that prompt, so she can reread her full question and continue down through the reply from its beginning.